# Decision guide: getting Claude Security findings into your own tools

Claude Security (beta, Enterprise plans) offers three routes for exporting findings to your tracking and notification systems: the Claude Security API, the Claude Security connector, and webhooks.

| Need | Route |
| --- | --- |
| A script or internal tool reads findings or manages projects | Claude Security API |
| You want to ask Claude or Claude Code about findings | Claude Security connector (MCP) |
| A system should be told when a new finding appears | Webhook |

**Choose the API for programmatic work.** Start by creating a personal access token under Claude Security settings. With it you can list and read projects and findings, resolve and reopen findings, and create and manage projects along with their repositories. The token acts as you. Whatever you cannot see or change yourself, it cannot see or change either, so a script reaches only what the token's creator can reach.

**Choose the connector for conversational work.** The connector is built on MCP, the Model Context Protocol. It lets Claude and Claude Code list and read your projects and findings, and resolve or reopen a finding when you ask for that. For creating and managing projects and repositories, turn to the API.

**Choose a webhook for notifications.** Webhooks are also created under Claude Security settings. A webhook pushes new-finding events into systems such as Slack or Jira, so people hear about a finding in the tools that they already watch.

The routes cover different needs and can be combined: a webhook announces a finding, and the API or the connector resolves it later.